**Two TRES Finance pricing queries compared**

In the tres-cost-basis skill of the TRES Finance plugin for Claude Code, missing fiat values are fixed in two parts: historical prices are looked up first and applied afterwards. The lookup uses the TRES MCP pricing queries, which draw on the platform's pricing engine. That engine aggregates CoinGecko, CoinMarketCap, exchanges and other sources. Two queries are available.

**`getStatelessPricing`** prices one asset at one moment. The asset is identified by `platform` and `assetIdentifier`, such as a contract address. `currencies` is required and `timestamp` is optional.

```json
{
  "platform": "ETHEREUM",
  "assetIdentifier": "0x...contractAddress",
  "currencies": ["USD"],
  "timestamp": "2020-11-24T09:01:26Z"
}
```

**`getBatchStatelessPricingByAssetClass`** prices several assets in a single call. Its `requests` argument has the type `[GetBatchPricesByAssetClassRequest]!`, and each entry names the asset by `assetClass`, the asset class ID written as a string.

```json
{
  "requests": [
    {
      "assetClass": "9082",
      "currencies": ["USD"],
      "timestamp": "2020-11-27T20:06:54Z"
    }
  ]
}
```

Both queries return `prices`, `assetClassId` and `symbol`. The `prices` field is a JSON object with lowercase currency keys, like `{"usd": 0.015}`, and it comes back as `prices: {}` when no price data exists. Empty results are common for obscure, delisted or DeFi-wrapped tokens.

For `missing_fiat` issues, which flag sub-transactions lacking a fiat price, the skill has Claude use the batch query with one request per issue, built from the issue's `assetClass.id` and `tx.timestamp`. If the default source returns nothing, Claude is told to set `apiSource` in the request to `COINMARKETCAP`, `CRYPTO_COMPARE`, `REGULAR_FLOW`, `COINBASE`, `BINANCE` and `KRAKEN`, in that order, before asking the user for a manual price. Prices are applied through a bulk fiat edit only after the user confirms.